Slow CI and more PRs than people can review are the common problems at deployment. One suggested setup keeps two human gates: a code owner's approval on each PR, and a hook that stops Claude's Bash deploy commands until a release manager signs off. Around those gates, Claude assists with diagnosing CI failures, applies the team's `REVIEW.md` to every PR, and handles review comments and failed checks once an engineer opens the PR with a slash command like `/ship`. Anthropic calls this the Walk level of Deploy in "The path to an AI-native SDLC".